**We're debating whether to move more jobs to batch processing on the Claude API. How can I tell how much of the bill is batched today?**

Add `service_tier` to the grouping of your cost read in the Usage and Cost Analytics API:

```
GET /v1/organizations/analytics/cost
  group_by[]=model
  group_by[]=cost_type
  group_by[]=token_type
  group_by[]=service_tier
```

The rows then separate by tier, which shows the spend that already runs on the batch tier. Sum `amount`, which is in cents. The exception is a Claude Enterprise organization: it can't split by service tier, so this batch-share read does not apply to it.